Years of work with Messages API streaming left a game studio with a trusted text accumulator. An engineer points it at the stream of a quest-dialogue agent on Claude Managed Agents. It renders nothing, because it looks for `content_block_delta` and waits for each block to open and close.

Event deltas (beta, header `managed-agents-2026-04-01`) intentionally use a different wire format, and accumulator code written for the Messages API does not carry over unchanged. A previewed `agent.message` gets a single `event_start` followed only by `event_delta` events. The delta type is `content_delta`, not `content_block_delta`. No per-content-block start or stop events exist, and the previewed event has no stop event.

The engineer should create a block entry on the first delta for each `delta.index` and finish the preview when the buffered `agent.message` arrives. On `span.model_request_end`, any preview still open gets closed.